A user who wants AI to produce a website or web app in seconds, and who wants the result to be professional, engaging and user-friendly, is the audience that one Claude marketplace listing addresses. Those three qualities and that speed are what the listing claims for the Website Generator MCP, the product powered by B12 and listed on claude.com as Website Generator by B12.